# The Claude for Legal Code of Conduct: Purpose, Reach and Origin

Claude for Legal is Anthropic's GitHub repository `anthropics/claude-for-legal`, which holds reference agents, skills and data connectors for legal workflows. The rules for taking part in the project are set out in the file `CODE_OF_CONDUCT.md`.

## The commitment

The document opens by committing the project to "providing a welcoming and respectful environment for everyone who participates in this project." It then names the characteristics that make no difference to this promise:

- age
- body size
- disability
- ethnicity
- gender identity and expression
- level of experience
- nationality
- personal appearance
- race
- religion
- sexual identity and orientation

Because level of experience is on the list, a newcomer is covered by the same commitment as a seasoned participant.

## Where the code applies

The code covers all project spaces. It names issues, pull requests and discussions, and then extends to "any other communication channels associated with this project," so the three named spaces are examples and not the full set. Its reach also goes beyond the project's own channels: the code applies when an individual is representing the project in public spaces.

## Where the text comes from

The Claude for Legal Code of Conduct was not written from nothing. Its closing attribution states that it is adapted from the Contributor Covenant, version 2.1.